Rafael keeps six Claude Code jobs going unattended. He tried to open the MCP server settings in one of them, saw a refusal, got pulled into a meeting, and now can't recall which job it was. The refusal began:

```text
Can't open MCP settings while no terminal is attached to this background session.
```

Claude Code marks the session for him. Background sessions have no interactive terminal of their own, so the `/mcp` settings list and `/install-github-app` can't open their dialogs while nothing is attached. After either of those two is refused, the session is listed under **Needs input** in agent view. Rafael looks there, attaches to the session, and runs `/mcp` again.

On versions before v2.1.216, a session didn't appear under **Needs input** after such a refusal, so that list won't help him locate it on an older install.